Sofia has only the address of a partner's protected MCP server. She has been emailing their team to ask which login service it uses, so that she can write the answer into her client's settings.

The MCP authorization flow (specification version 2026-07-28, HTTP-based transports) lets the client discover this itself. It begins like this:

1. The client sends an MCP request without a token.
2. The MCP server answers with HTTP 401 Unauthorized and a `WWW-Authenticate` header.
3. The client extracts the `resource_metadata` URL from that header.
4. It requests the Protected Resource Metadata from the MCP server, which returns it.
5. It parses the metadata, extracts the authorization server or servers, and determines which one to use.

The authorization server is the party that interacts with the user when necessary and issues access tokens.